A warehouse inventory app interrupts its Claude Managed Agents (beta) session when a manager cancels a stock reconciliation. The app then discards its queue of pending tool requests, assuming the interrupt cleared them, and the session appears stuck.

The reconciliation is a workflow run, a dynamic workflow executing across several threads. After a `user.interrupt`, a tool call from one of those threads might still be waiting on the client, and every such call needs an answer. How to cancel depends on the kind of call:

- A call that asks for confirmation is canceled by denying it.
- An allowed custom tool call is canceled by sending a result with `is_error` set to `true` and text in `content` that says why, such as "Canceled by the manager."

The app should keep its queue and answer each entry this way.